A scuba logbook app suddenly recorded a dive of 42 meters lasting 18 minutes, when the diver had reported 18 meters for 42 minutes. Its parser took the first value in the tool input as depth and the second as duration, and the app had just moved to Claude Opus 5.6.

The app uses strict tool use, where a tool marked `strict: true` gets input that follows its schema. On Claude Opus 5.6, all fields of a strict tool's input can come in any order. In structured outputs, which return schema-shaped JSON, optional fields can also come in any order. Both of these inputs mean the same dive:

```json
{"depth_m": 18, "minutes": 42}
```

```json
{"minutes": 42, "depth_m": 18}
```

Parsing code should read values by key, looking up `depth_m` and `minutes` by name, so that position no longer matters.